**Quick check: the prompt cache TTL on the Claude API begins counting once the response is done, right?**

No, it begins earlier. The lifetime (TTL) is measured from the start of the request that writes or reads the cache entry, not from the end of its response. Generation time uses up part of it.

The window for a follow-up to reuse the cache is therefore the lifetime minus the generation time. With the default 5-minute lifetime, a report that takes 4 minutes to generate leaves about 1 minute for the next request to start.

If your requests produce long responses and the next one might not start until the lifetime has elapsed, use the 1-hour cache TTL instead.